`read_console` returns a tab's console output as text in the Claude API's browser use tool (`browser_toolset_20260801`), with one line for each log, warning, or error entry. It lets Claude trace an unresponsive button to a script error without a series of screenshots. As an optional member it starts disabled:

```json
{
  "type": "browser_toolset_20260801",
  "configs": { "read_console": { "enabled": true } }
}
```

Console entries are controlled by the page and often contain secrets. Your executor should redact credential-like values it doesn't want in Claude's context and truncate very long entries.